**A conversation at onboarding: choosing effort for Claude Opus 4.7**

*New hire:* I'm building a tool that searches our knowledge base in a loop. What should `output_config.effort` be?

*Mentor:* That parameter decides how many tokens the model spends. On Claude Opus 4.7, start at `xhigh`. It's the recommended entry point for coding and agentic work, and for exploratory jobs like repeated tool calling, detailed web search and knowledge-base search. The API default is `high`, so set it yourself, and expect meaningfully higher token usage.

*New hire:* Does anything else change at that level?

*Mentor:* Raise `max_tokens`. At `xhigh` or `max`, the model needs space to think and act across subagents and tool calls. Try 64k tokens first and tune from there.

*New hire:* Why not go straight to `max`?

*Mentor:* Save it for frontier problems. Most workloads pay a lot more for a small improvement, and some structured-output or less intelligence-sensitive tasks get overthought. For advanced work generally, `high` is often the best balance of quality and efficiency. `medium` covers the average workflow at lower cost.

*New hire:* Our old Claude Opus 4.6 script used `low`. Can I reuse that?

*Mentor:* Only for short, scoped tasks. Claude Opus 4.7 takes effort levels more literally than Claude Opus 4.6, above all `low` and `medium`, and at lower levels it does what you asked without extras. Give it an explicit checklist if the task has multiple sections.

*New hire:* And if its reasoning on a hard problem looks shallow?

*Mentor:* Turn effort up before you touch the prompt. When latency keeps you at a low level, add something targeted: "This task involves multistep reasoning. Think carefully before responding."